**Setup checklist for managing Claude Tag Bundle credentials by API?**

The Claude Tag API is in beta and restricted to Claude Enterprise organizations. On top of its general prerequisites, working with the credentials that a Bundle holds for outside services takes three things:

1. **An Enterprise Admin API key with the right scopes.** Put it in `ANTHROPIC_API_KEY`. Reading requires `read:claude_tag`, and making changes requires `write:claude_tag`.
2. **The Bundle's ID.** It begins with `capp_`, as in `capp_011CZkZjLP1cWxj5EtMmdgbq`.
3. **An attachment.** Attach the Bundle to every Slack channel or workspace in which Claude should use its credentials.

An audit script that only lists credentials needs the read scope, while a rotation job needs the write scope for its changes.